**What do the "Design systems" and "Motion" toggles in the role editor actually give people?**

Both are capabilities that you can grant or withhold in a custom role on a Claude Enterprise plan. Design systems gives members the ability to create design systems and to edit them. Motion gives members the ability to make short motion pieces, which play in place and can be exported as video.

They follow the usual rules for capabilities. A custom role only affects members whose role is set to "Custom," a member has the capability if any of their custom roles grants it, and no custom role can grant a feature that is disabled at the organization level.